**`compaction_control` and `body=bytes`**

`compaction_control` and `body=bytes` are unrelated features that share a fate: both break when a project moves from 0.x to 1.x of the `anthropic` Python SDK. Server-side compaction replaces `compaction_control`, so the option comes out of the Claude API code that set it. Bytes that were passed through `body=` go through `content=` instead.

```python
# payload is a bytes object
body=payload      # 0.x
content=payload   # 1.x
```